Amazon Bedrock (`bedrock-runtime`) is the single platform that rejects automatic prompt caching for Claude. Automatic caching is requested with a `cache_control` field at the top level of the request, and `bedrock-runtime` answers such a request with a 400 error. Prompt caching still works there through explicit cache breakpoints, which means attaching `cache_control` to the content blocks themselves, as on this system prompt block:

```json
"system": [
  {
    "type": "text",
    "text": "You are a helpful assistant.",
    "cache_control": { "type": "ephemeral" }
  }
]
```

All other platforms accept the top-level field.